Workspace selection in an API request takes a different form on each of two cloud platforms. Claude Platform on AWS reads the workspace from a request header named `anthropic-workspace-id`. Claude Models on Google Cloud (Anthropic managed) takes it from the base URL of the request. A workspace here is a division of an organization's API usage, used to separate projects, environments or teams.